Routine work goes to agents while high-impact changes stay under the oversight of HCLTech engineers: this was the arrangement Anthropic described on October 21, 2026 for one part of its partnership with HCLTech. It applied to the planned integration of Claude and Claude Code, with policy guardrails and exception handling, into the IT services platform named AI Force.